reportaproblem.apple.com is where a Claude for iOS subscriber requests a refund from Apple. The steps are:

1. Sign in with the Apple Account used to purchase the subscription.
2. Tap or click "I'd like to," then choose "Request a refund."
3. Choose a reason and click "Next."
4. Select the Claude subscription and click "Submit."

Apple reviews the request and notifies the user of its decision, and the status is visible on the same site at any time. A refund request doesn't cancel the subscription; cancel it separately to avoid future charges.